# How to take a Claude Agent SDK agent from a laptop to a hosted deployment

An agent built with the Claude Agent SDK is a long-lived process. Each `query()` call makes the SDK spawn a `claude` CLI subprocess that owns a shell, a working directory and session files on disk. The steps below move such an agent onto your own infrastructure.

**1. Read the walkthrough.** Anthropic publishes a Hosting cookbook, a notebook that goes through hosting an agent. It lives in the `anthropics/claude-cookbooks` repository on GitHub, at `claude_agent_sdk/07_Hosting_the_agent.ipynb`.

**2. Pick the deployable code for your target.** The notebook is paired with code that you can deploy, kept in the `claude_agent_sdk/hosting` directory of the same repository. Three targets are covered: Docker, Modal and Kubernetes.

**3. Decide where transcripts will live.** By default the SDK writes session transcripts to the container's filesystem, under `~/.claude/projects/`, or under the `projects/` directory of `CLAUDE_CONFIG_DIR` when that variable is set. Those files are lost when the container restarts, scales down or moves to a different node. To keep transcripts available across hosts, give the deployment a `SessionStore` adapter, which is the Agent SDK's mechanism for persisting them.

**4. Separate tenants in the store.** When one container serves several tenants and you pass a `SessionStore`, each tenant needs its own storage location. A separate key prefix in your adapter is one way to provide it.

All of this applies when you run the agent loop yourself. A team that doesn't need the loop on its own infrastructure can consider Managed Agents, where Anthropic hosts the agent loop and the application sends events and receives streamed results through the client SDKs or the REST API.